**Q: Our docs MCP server is wide open, no auth at all. I gave the Claude Office add-in just its URL, and now users get a sign-in prompt that goes nowhere. What did I miss?**

Add `"discover": false` to the entry. In the `mcp_servers` array used by the Claude add-ins for Excel, PowerPoint, Word, and Outlook on a third-party platform, `discover` sets whether users sign in with OAuth, and it defaults to `true` when an entry has no `headers`. A server without authentication has no `headers`, so without the field the add-in offers a sign-in that the server can't complete.

```json
{ "url": "https://docs.example.com/mcp", "label": "Public docs", "discover": false }
```

With this setting, the add-in connects when it loads.